Daniel looks after IT for a marketing agency and has just given Claude an Asana token in Claude Tag. He opens a blank document and begins writing notes meant to teach Claude how Asana requests work, assuming that he has to supply that knowledge himself.

Anthropic's plugin marketplace has an Asana plugin for this purpose. The Claude Tag Asana connector, which holds Claude's credential and calls Asana's HTTP API, should be paired with the Asana plugin so that Claude knows how to call the API. The two pieces do different jobs: the connector supplies access, and the plugin supplies the know-how.

Daniel has two routes to the plugin. If the Asana connect form offers to include it, he leaves that box selected. Otherwise he adds the plugin on the **Skills and plugins** tab in the Claude Tag admin settings.